**MCP tool calls failing silently in Claude Desktop**

A tool call is Claude's use of one of the tools that a local Model Context Protocol (MCP) server exposes to Claude Desktop. When Claude attempts such calls and they fail silently, take three steps:

1. Check Claude's logs for errors.
2. Verify that the server builds and runs without errors.
3. Try restarting Claude Desktop.

The logs are in `~/Library/Logs/Claude` on macOS, `%APPDATA%\Claude\logs` on Windows and `~/.config/Claude/logs` on Linux.